A single Claude Managed Agents session can produce several webhook events, for example `session.status_run_started` on every transition to `running`. Deduplicating on the session's ID would therefore throw away real events along with the retries. The resource ID, such as `session_01XYZ...`, is what the deprecated `data.id` field contains, so it is the wrong key for that job. The identifier of the event itself sits one level up, in the envelope's top-level `id`, begins with `whe_`, and is the value to deduplicate on.